Failure handling is the organization setting that Inference hooks (Claude Enterprise only) apply when a call to the AI security server ends in a webhook failure. It determines whether the affected request or file is blocked or proceeds without inspection. These outcomes count as webhook failures:

* a timeout
* an endpoint that can't be reached
* a status other than 200, including a redirect
* a response body that can't be parsed or is oversized

None of them is ever turned into a deny verdict.